A solo developer runs a book-club app where members meet by video on their iPhones. One member's connection drops for a moment, another switches to a different app and comes back, and afterwards the grid of faces and the list of names no longer match who is actually in the call.

For Zoom Video SDK apps on iOS, the troubleshooting guide in the Zoom plugin (`partner-built/zoom-plugin` in Anthropic's `knowledge-work-plugins` repository) lists this as participant list or video tile desync. It advises rebuilding the UI from delegate events, the callbacks the app's delegate receives, rather than only from cached arrays the app has stored. It also says to handle reconnects and the app's moves between foreground and background. Both events the developer saw fall under that second point, so he adds handling for each and drives the tiles from delegate events.